**Q: We have a live demo with a test user right after I finish configuring our Linked billing app. Any timing gotcha?**

Leave a gap of a few minutes between your last **Save** and the link attempt. A change that you save to a Linked billing app (beta on Claude Platform) in the Claude Console can take a few minutes to reach `auth.claude.com`, Anthropic's authorization server.

Scopes show the effect clearly. A pushed authorization request sent in the few minutes after you change the app's scopes, before the change arrives, is refused with `invalid_scope`; the remedy is to wait and send it again. Finish your edits, give them those few minutes, and then start the demo.